`inferenceVertexOAuthLoginHint` is a string key in Claude Desktop on 3P's Vertex settings, labeled "Google OAuth login hint" and available since version 1.12603.0. It pre-fills Google's account chooser and forwards the user to the organization's federated identity provider (IdP). The value may contain the placeholder `{username}`, which expands to the user's operating system login name.